**How the target standard decides a K–2 literacy lesson**

Whether a kindergarten to grade 2 literacy lesson concentrates on decoding or on comprehension depends on the standard being taught. A Foundational Skills standard, coded RF, produces a phonics and decoding lesson. A Reading Literature or Informational standard, coded RL or RI, produces a comprehension lesson delivered through a read-aloud. Either way a short phonics review serves as the warm-up, so the difference lies in primary focus. The Claude for Teachers skill `k12-lesson-plan-creation` labels these Lesson Type A and Lesson Type B respectively.